`ip-renewal-watcher` is the scheduled agent in the IP Counsel Plugin of Anthropic's claude-for-legal repository. It tracks the portfolio register, the plugin's record of IP registrations, and surfaces upcoming renewal deadlines at the cadence the user chooses. Its default cadence is weekly. On each run it computes which renewals, affidavits and maintenance items fall due in the next 90 days and posts a ranked deadline report.